**I inherited our Claude Platform on AWS setup. How do I work out which workspaces have Access Transparency, and can I clear it from the ones where we don't want it?**

Ask your Anthropic account team. They can tell you which of your organizations and workspaces have it.

Clearing it isn't an option: Access Transparency can't be turned off once it's on. The feature records Anthropic personnel access to the data that it covers. On Claude Platform on AWS, it turns on one workspace at a time, when someone turns on Enterprise Frontier Safeguards (in beta) for the workspace or attaches a customer-managed key to it. Different rules apply in an organization that carries customers' traffic for a company offering Enterprise Frontier Safeguards to its customers.